Graded essay practice and card drilling rely on different helper skills in the law-student plugin of Anthropic's claude-for-legal repository. Essay prompts are run through the `bar-prep-questions` skill and marked against the essay-mode rubric. Cards are run through the `flashcards` skill in its `--drill` mode. A student picks between them, for a chosen number of prompts or cards, by passing `--essay` or `--flashcards` to the `session` skill.